The console on your server is the place to view resources when you self-host Claude Managed Agents. It is distinct from the Claude Console at https://platform.claude.com, where resources from a self-hosted server don't appear. The server has its own database, so agents, skills, vault credentials, and memory stores that you create there are inspected through the server's own console.